**Is the slash command file sound, and does it work?**

Before a Claude Code slash command ships, its author confirms that the file sits in the right place, ends in .md, uses correct Markdown and has valid YAML frontmatter (the header of configuration fields) where one exists. Next comes behaviour: listing in `/help`, a clear description, error-free execution, and working arguments, file references and any bash execution. These are Structure and Functionality, the first two of six categories, followed by Edge Cases, Integration, Quality and Distribution, in the pre-release checklist of the plugin-dev command-development skill in anthropics/claude-plugins-official.